Removal of Google Cloud access is not a stop control for Claude Managed Agents (beta). On Claude Models on Google Cloud (Anthropic managed), a running session carries on after a person's access is taken away. A scheduled deployment, which starts sessions on a schedule, is not stopped either. Both have to be shut down through the Managed Agents stop procedure. That procedure opens with a `user.interrupt` event sent by itself and, for a scheduled agent, continues with pausing or archiving the deployment.